The operations lead of a small IT team at a government agency is asked to support an AI project, and his first question is how many servers his staff will have to set up and maintain. With Claude on Google Cloud's Vertex AI, the agency does not have to provision or manage infrastructure for the models. Anthropic explained in its April 2, 2025 announcement that Claude on Vertex AI offers fully managed and serverless models as APIs, so agencies can implement AI solutions that meet their technical and security needs without that work. His team still sets up a Google Cloud environment with Assured Workloads, which supplies security and compliance controls for government workloads. Developers then build with Claude using the Vertex AI API endpoints.